The ICD-10-CM Coding Skill lives at `skills/icd10-cm` in the Claude for Healthcare plugin, published in the anthropics/healthcare GitHub repository. It reads clinical notes and extracts billable ICD-10-CM diagnosis codes from them, working the way a professional coder builds a claim. Its role is to assist coding workflows. It does not replace review by a certified coder, and final responsibility for the claim remains with the billing provider.